**I've cloned the browser-use-demo and added my key. How do I launch it, and can it pick up my code edits while I work?**

You start the `browser-use-demo` quickstart from Anthropic's `claude-quickstarts` repository with Docker Compose. The standard command is:

```bash
docker-compose up --build
```

For development, add the `--watch` flag. It turns on file watching, which automatically syncs your changes:

```bash
docker-compose up --build --watch
```

Docker and Docker Compose both need to be installed, and your `ANTHROPIC_API_KEY` needs to be in the `.env` file. Whichever command you choose, the README's safety notes describe the project as a demo for learning and development purposes only.